The archive script at a coffee roaster saves conversations before it removes a seasonal-blend workspace from Claude Enterprise. It filters chats by project ID, which seems natural. For a project in the new projects experience (`is_coordinated` is `true`), that filter is too narrow.

Chats that the Compliance API's Delete project endpoint can affect may belong to any project or to none, and the delete response doesn't say which ones were touched. The export should therefore start from the project's owner. Call List chats with the owner's ID in `user_ids[]` and omit `project_ids[]`:

```text
GET /v1/compliance/apps/chats?user_ids[]={user_id}
```

Then fetch each chat's content with Get chat messages before deleting the project. Both calls need a Compliance Access Key with the `read:compliance_user_data` scope; an Admin API key gets 403 Forbidden.